The volunteer who maintains a community radio station's playlist tool has one server, no federation setup, and a wish to let a Claude agent query the playlist MCP server on the station's private network. He would rather paste in a secret than configure an identity provider.

MCP tunnels on Claude Platform (research preview) support a manual flow without programmatic access. After creating the tunnel in the Claude Console, he does three things:

1. On the tunnel detail page, he clicks the eye icon next to **Token** to reveal the tunnel token, and treats it as a secret.
2. He generates a CA certificate himself and registers it on the tunnel, in the **Certificates** section.
3. He supplies the token and his server certificate as secrets to the tunnel stack, the software that runs inside his network.

Managing certificates requires the admin role in the organization.